A ferry operator's booking team follows a house rule: any dependency update that could break the build waits for the off-season. A new release of their Claude client library for PHP mentions refined type annotations in doc comments, and someone wants to postpone it on that basis alone.

The Anthropic PHP SDK's versioning policy covers this case. The package follows SemVer (semantic versioning) conventions, and it classifies improvements to its PHPDoc type definitions as non-breaking. PHPDoc types live in comments and are not part of runtime behavior, so sharpening them does not alter what the booking code does when it executes. The team should expect such improvements to arrive without a new major version number, and should not read them as a breaking change under the SDK's policy.